**`custom_tool_use_id`: linking a result to its tool call**

`custom_tool_use_id` is the field of a `user.custom_tool_result` event that says which custom tool call the result answers. In Claude Managed Agents (beta), its value looks like `sevt_abc123`. The same event holds the tool's output in a `content` array of blocks and has a boolean named `is_error`, set to `false` in this example.

```json
{
  "type": "user.custom_tool_result",
  "custom_tool_use_id": "sevt_abc123",
  "content": [{ "type": "text", "text": "Result data" }],
  "is_error": false
}
```